Where does a paused stream put the value needed to carry on? The developer of a board-meeting briefing tool searched the very last event, `message_stop`, and found only its type.

For Resumable Messages, a beta feature of the Claude API, the resumption token comes one event earlier. It sits in `message_delta`, at `delta.stop_details.resumption.token`, next to the `stop_reason`:

```sse
event: message_delta
data: {"type": "message_delta", "delta": {"stop_reason": "max_tokens", "stop_sequence": null, "stop_details": {"type": "max_tokens", "resumption": {"type": "available", "token": "Er0BCkYIBxgC..."}}}, "usage": {"output_tokens": 32768}}

event: message_stop
data: {"type": "message_stop"}
```

The tool's handler for `message_delta` should confirm that the resumption type is `available` and save the token. In this example the stream paused at `max_tokens`, and `message_stop` follows to close it.